Keys belonging to an organization stop working once it is deleted, but that does not mean its attestation history is gone. The records of who attested to, changed or cleared attestations on the claude.ai Security posture page are not removed by the deletion. They remain in the Compliance API Activity Feed, which retains activities for 6 years.